**How to adjust a sandboxed Claude Code session after 2.1.349**

Claude Code, Anthropic's coding tool, can run shell commands inside a sandbox that limits the sites and paths they reach. Version 2.1.349 changed how that sandbox treats the network, shell startup files and path entries. Work through these steps after upgrading.

1. **Learn the new network prompt.** A command aimed at a site you haven't allowed now fails at once, and a card asks you about the site after the turn. Press `Ctrl+X O` to allow it for this session or `Ctrl+X Y` to allow it always. Claude then retries.

2. **Check what your shell startup files provide.** On macOS and Linux, sandboxed sessions run those files in an empty folder, so project-only aliases and functions don't load. In Claude Desktop, variables don't load either, and the fix there is to set `env` in settings.

3. **See whether your shell reads a startup file for every command.** `.zshenv` is one such file. If your shell works this way, a sandboxed session asks before a Bash command that sets a variable runs outside the sandbox. In `claude -p`, it refuses that command instead of asking.

4. **Remove stray spaces from sandbox paths.** On macOS, Linux and WSL, an `allowRead` or `allowWrite` path that ends in a space opens only that exact name, space included. If the space is a typo, the entry names something other than what you meant, so delete it.